A developer who prefers pnpm or bun to npm gets a chance to say so before a new Claude Agent SDK project is built. The instructions have Claude announce the tools it plans to use, check with the user that these are the right ones, and honor the stated preferences while executing on the requirements. This confirmation step is written into the `/new-sdk-app` slash command, part of the agent-sdk-dev plugin in Anthropic's claude-plugins-official repository.